**Where a failing policy script's messages end up**

Amara works the help desk. Two tickets say Claude Code refused to start. One screenshot shows a clear error from the company's policy script, while the other mentions only a time limit.

Both come from a failed `policyHelper`, the executable that computes Claude Code's managed settings at startup, and the printed reason depends on how it failed. After a non-zero exit, the reason includes the helper's stderr, or its stdout when stderr is empty. After a timeout, the reason names the `timeoutMs` limit and includes none of the helper's output, which explains the sparse second ticket.

For more detail, Amara asks the developer to start Claude Code with `--debug`. With that flag, Claude Code writes the helper's stderr from every run to the debug log.